`thread` is the request field to leave out when a Claude API message thread compacts (threshold compaction, beta) while an async tool call is running. Do not create a new thread from that `compaction` block. Send the full conversation instead: the earlier messages, then the block, along with the edit.

```json
"context_management": {
  "edits": [{ "type": "compact_20260112", "pause_after_compaction": true }]
}
```

Carry on this way until a later `compaction` block has a summary and no call running at it. That later block is the one to start the new thread from.